**Q: A teammate told me SEP-2106 means an MCP tool's input schema can now be anything, even a bare string or array. True?**

That goes too far. Under SEP-2106, the Final Model Context Protocol (MCP) proposal created on 2026-01-06, a tool's `inputSchema` must still declare `type: "object"`. The reason is that the arguments passed to a tool are always an object. What the proposal changed is everything next to that declaration: `inputSchema`, the JSON Schema describing a tool's arguments, accepts any additional JSON Schema properties, where it was previously limited to `type`, `properties` and `required`. Your teammate may be thinking of `outputSchema`, which did lose the object requirement. SEP-2106 is a historical record of the accepted design, so the current MCP specification has the final word.